**File reference: what modernize-assess leaves on disk**

In single-system mode, the `modernize-assess` command of the code-modernization plugin for Claude Code produces the following files. `$system` stands for the name of the assessed system.

**`analysis/$system/ASSESSMENT.md`** is the main document. It opens with an Executive Summary of 3–4 sentences (what the system is, how big, how risky, the headline recommendation). System Inventory and Architecture at a Glance follow, then Production Runtime Profile (or "no telemetry available"), the top 10 Technical Debt items, Security Findings as a CWE table, the top 5 Documentation Gaps, Relative Scale and the Recommended Modernization Pattern.

**`analysis/$system/ARCHITECTURE.mmd`** holds the domain diagram from the legacy-analyst subagent, which maps the system's functional domains.

**`SECRETS.local.md`** is written when credentials were found. For each credential it records a masked preview, `file:line`, type, what the credential grants, a production-or-test guess and rotation advice. Raw values appear only with the `--show-secrets` flag, as an extra column in this file and nowhere else.

**`analysis/.gitignore`** is created or appended to when credentials were found, so that it lists `SECRETS.local.md` and `*.local.patch`. In a git repo, Claude is told to run `git check-ignore -q analysis/$system/SECRETS.local.md` before writing any finding.

**`analysis/$system/REPORT.html`** is refreshed at the end:

```
python3 "${CLAUDE_PLUGIN_ROOT}/scripts/build_report.py" $system
```

The refresh is a convenience. If the script fails or `python3` is missing, Claude says so in one line and carries on. It then tells the user that the assessment is ready and that the next step is `/code-modernization:modernize-map $system`.